What is kept when a request to Claude includes a JSON schema for the response to follow? Only the schema itself, which is cached for as long as 24 hours counted from the last time it was used. The prompt is not stored, and the output is not stored either. These terms make up the qualified Zero Data Retention (ZDR) eligibility of structured outputs on Claude Platform, and Covered Models are subject to restrictions.